An online bicycle parts retailer runs text ads and product ads on Google and wants to try the same on Bing. Before adding another tool, the owner needs to know which campaign types it actually supports on each platform.

For Adspirer Search Ads, a plugin on the Claude marketplace, the coverage differs by platform. On Google Ads, it covers three campaign types: Search, Shopping and Performance Max. On Microsoft Advertising (Bing Ads), it covers search and shopping. The listing puts it this way: "Covers Search, Shopping, and Performance Max campaigns on Google Ads, plus Microsoft Advertising search and shopping." The retailer's text and product ads therefore fall within the listed coverage on both platforms, while Performance Max is named only for Google Ads.